**Briefing for reviewers of Zoom Windows Meeting SDK listener code**

*Subject.* The partner-built Zoom plugin in anthropics/knowledge-work-plugins carries a Virtual Method Implementation Guide. It explains how C++ listener classes satisfy the SDK's event interfaces, in which every pure virtual method (a declaration ending in `= 0`) must be implemented.

*Version scope.* The guide is based on SDK v6.7.2.26830, and required methods may differ in other versions. A project on another version should list its own methods and compare them with the guide to find additions and removals:

```bash
grep "= 0" SDK/x64/h/auth_service_interface.h
grep "= 0" SDK/x64/h/meeting_service_interface.h
```

*Quick checks.* Three commands cover three review questions. To see every pure virtual method in the SDK, use `grep "= 0" SDK/x64/h/*.h`. To read one method's signature, use a command such as `grep -A 5 "onAuthenticationReturn" SDK/x64/h/auth_service_interface.h`. To verify that a listener is complete, use `grep "override" src/AuthServiceEventListener.h`, whose results should match the SDK's method count.

*Platform guards.* Some methods exist only for WIN32, and `onNotificationServiceStatus` in `IAuthServiceEvent` is one of them. When such a method fails to compile, the guide attributes it to a missing `#if defined(WIN32)` wrapper. Both files need the guard, so a reviewer should look for it twice:

```cpp
// In .h file
#if defined(WIN32)
void onNotificationServiceStatus(SDKNotificationServiceStatus status, SDKNotificationServiceError error) override;
#endif

// In .cpp file
#if defined(WIN32)
void AuthServiceEventListener::onNotificationServiceStatus(SDKNotificationServiceStatus status, SDKNotificationServiceError error) {
    // Empty implementation is fine if you don't need this
}
#endif
```